Luis, a security consultant on his company's internal platform team, ran a vulnerability scan from his coding assistant and another through the hosted service on the same repository. In his write-up he planned to state that both runs used an identical model.

He should check before claiming that. The Claude Security plugin for Claude Code and hosted Claude Security share the same technology but are separate features, and they do not necessarily use the same model. Hosted Claude Security, in beta for Enterprise plans, powers its scans with a Claude Mythos model, and users receive findings without direct model access. The plugin uses whichever models are available in the user's Claude Code account.

To describe the plugin run accurately, Luis should look at which models his own Claude Code account offers and report the one used there.